**Checking an async Claude stream's outcome without a handler class**

Writing an anonymous `AsyncStreamResponse.Handler` is optional when all you want is to learn how a stream ended. In the Anthropic Java SDK, the chunk callback can remain a lambda, with the success or failure logic placed in a `whenComplete` callback. A null `error` there means the Claude API stream finished normally, and any other value means it failed. The step that connects the two is `onCompleteFuture()`.

```java
client.async().messages().createStreaming(params)
    .subscribe(chunk -> {
        IO.println(chunk);
    })
    .onCompleteFuture()
    .whenComplete((unused, error) -> {
        IO.println(error != null ? "Something went wrong!" : "No more chunks!");
    });
```